# Design note: saved settings and per-session overrides in Claude Code

Two Claude Code keys, `advisorModel` and `alwaysThinkingEnabled`, each store a lasting choice in a settings file and can be overridden from outside it. Their defaults point in opposite directions, and their overrides differ.

```json
{
  "advisorModel": "opus",
  "alwaysThinkingEnabled": false
}
```

**The advisor starts off.** `advisorModel` names the model that responds when Claude calls the server-side advisor tool. With the key unset, which is the default, there is no advisor. The feature is deprecated and turns off starting in January 2027.

**Thinking starts on.** Extended thinking is active by default for models that support it, so `true` is a no-op and only `false` matters, disabling thinking in every session. The key works in any settings file and is usually changed through `/config`. Models that always think, such as Opus 5.5, Sonnet 5.5, Haiku 5.5 and the Fable models, are unaffected by `false`.

| Override | Overrides | Effect |
| :- | :- | :- |
| `--advisor` flag | `advisorModel` | Takes precedence for one session |
| `CLAUDE_CODE_DISABLE_ADVISOR_TOOL` | `advisorModel` | Turns the advisor off, and the key can't turn it back on |
| `MAX_THINKING_TOKENS` set to `0` | `alwaysThinkingEnabled` | Turns thinking off for one session, with the same model and provider limits as `false` |
| `MAX_THINKING_TOKENS` set to a positive value | `alwaysThinkingEnabled` | Turns thinking on for one session, even when the key is `false` |

With the file above, a developer who wants thinking for one hard task can set a positive `MAX_THINKING_TOKENS` and leave the file alone. On an adaptive-reasoning model, the particular number is ignored.